**My meal-planning prompt for Claude opens with "What should this person eat?" It's short and simple, so it's already clear enough, isn't it?**

A short prompt can still be weak. The Claude Academy course "Claude with Amazon Bedrock" uses that exact line, "What should this person eat?", as its example of a weak prompt. It is a question instead of an instruction, and it leaves Claude to guess what to produce.

The course applies clear and direct prompting, meaning plain wording structured as an instruction with a leading action verb, and rewrites the line as: "Generate a one-day meal plan for an athlete that meets their dietary restrictions."